**Questions and answers: `ant` CLI logins and direct HTTP calls to the Claude API**

These answers concern `ant`, the command-line tool for Claude Platform, and the access token that comes with an `ant auth login` sign-in.

**I have always sent `x-api-key`. Can my CLI access token go there too?**
No. That header is for API keys only. An access token from `ant auth login` is a bearer token, which means that it is sent in the `Authorization` header after the word `Bearer`:

```bash
-H "Authorization: Bearer $(ant auth print-credentials --access-token)"
```

**How do I learn which organization and workspace my login belongs to?**
Run `ant auth status`. It confirms both the organization and the workspace that the CLI is logged in to, which makes it a useful check before you send requests.

**I logged in successfully. Does that guarantee that the CLI is using that login?**
It does not, because the login is one of several credential sources, and an environment variable can override it. You do not have to search for the conflict blindly: `ant auth status` prints a warning when an environment variable is overriding your login.

**My `curl` script works in my terminal. Should I carry my login over to the build pipeline?**
Use a different method there. In CI (continuous integration), authenticate calls to the Claude API with Workload Identity Federation rather than with credentials from `ant auth login`.